**Q: Every new session on my `claude remote-control` server dies with `Session failed: program not found:`. How do I recover?**

That error appears when the program file the Remote Control server started from is gone and Claude Code finds no newer version to run, so new sessions fail. The terminal can also show `Session failed: spawn error:` with `ENOENT` for this situation. To recover:

1. Stop the server.
2. Install Claude Code again if `claude` doesn't run in your shell.
3. Run `claude remote-control` again.

Your version matters here. Before Claude Code v2.1.318, new sessions failed this way even with a newer version installed, so on those builds the error doesn't show that a replacement is absent.